The plan-payroll skill in Anthropic's Small Business plugin tells Claude to give the cash verdict in one line before anything else. The verdict is covered, tight, or short by a named dollar amount on a named date. A gate follows. If payroll is comfortably covered, Claude is to ask whether to skip the collection step and go straight to the run. If a gap exists, Claude is to present it and wait for an explicit "see what we can collect" before starting Step 2, the overdue-invoice step.